Harvest season tripled the work of the crop-pricing agents at a farmers' cooperative, and this afternoon the session review stopped with a message about a limit. Inés wants to know how soon she can try again.

On a self-hosted Managed Agents server, risk detection has a daily spend limit. Once it is reached, the page says "Risk detection limit reached", and it can also show **Couldn't check any sessions**. The limit resets at 12:00 AM UTC, not at local midnight. After that time, Inés can click **Run check** or let the daily check run.

For the rest of the season, an administrator can select fewer agents so that checks stay under the limit. She shouldn't expect an alert from the stopped check, because a check that reaches the spend limit sends no email.